**Thread lifecycle events on the Managed Agents session stream**

Five event types report the lifecycle of threads in a Claude Managed Agents (beta) multiagent session, where a thread is the context-isolated event stream of one agent:

- `session.thread_created`
- `session.thread_status_running`
- `session.thread_status_idle`
- `session.thread_status_rescheduled`
- `session.thread_status_terminated`

They arrive on the session stream. Every one of them includes `session_thread_id`, identifying the thread, and `agent_name`, naming the agent that runs in it.